**Worktrees are a real pain in my repo. Do Claude Code background sessions have to use one, or can they just edit my checkout?**

They can edit it directly if you opt in. Claude Code 2.1.143 added the setting `worktree.bgIsolation: "none"`, which lets background sessions change the working copy without going through `EnterWorktree`. It is meant for repos where worktrees are impractical.

If you do keep using worktrees, the same release made cleanup safer. When `git worktree remove` fails, cleanup no longer falls back to `rm -rf`, which prevents the loss of gitignored or in-progress files.